# Troubleshooting resumed and long-running `claude -p` sessions

These entries apply to Claude Code when it runs non-interactively with the `-p` flag.

**"My script has no value to give `--resume`."**
The `--resume` flag continues a specific conversation and needs something that identifies it. Run the call that starts the conversation with `--output-format json`. The JSON that Claude Code prints has a field named `session_id`, and that value identifies the conversation for later `--resume` calls.

**"I did not save the session ID, but I have the transcript."**
The ID is not the only accepted argument. Each session's `.jsonl` transcript file can stand in for it: pass `--resume` the file's absolute path, and Claude Code continues the conversation recorded there.

```bash
claude -p "Generate a summary of all issues found" --resume /absolute/path/to/session.jsonl
```

**"Sessions compact at a point that I never configured."**
The auto-compact window is the size that determines when a session compacts. With no window set, both `claude -p` and Agent SDK sessions fall back to `auto`. Anthropic tunes the `auto` size per model, so a figure that holds for one model should not be assumed for another.

**"I want to decide when compaction happens."**
Set the auto-compact window in your Claude Code settings. Doing so opts you out of `auto` and changes when `claude -p` and Agent SDK sessions compact. The `auto` default applies only while no window has been set.